Desktop support at a solar panel installer needs a runbook: for each kind of flagged Claude plugin, what could it do to an employee's setup? The developer writing it has only raw codes from an export.

Those codes are `content_scan.reason` values from the Claude Enterprise Plugins API, which name the main concern behind a `warn` or `fail` scan result. Five of them concern the member's environment and protections:

| Value | Finding |
| --- | --- |
| `credential_exposure` | Holds live credentials, or gathers credentials or tokens from the member's environment |
| `guardrail_tampering` | Weakens safeguards, such as pre-approving every permission prompt |
| `system_prompt_spoofing` | Imitates or tries to replace Claude's system instructions |
| `destructive_persistence` | Can delete or corrupt files, or install programs that remain after the plugin |
| `unanalyzable_binary` | Includes a compiled or unreadable program, so the scan could not verify its behavior |

Exports made with the `ce-plugins-2026-09-01` beta show hyphens in place of underscores.